**A timeline of engineering and deployment articles in Perspectives, September to October 2026**

On claude.com, the page at claude.com/resources/perspectives hosts a collection called Perspectives. Its subject is where AI is headed, as seen by builders and leaders working out what comes next, and it collects their ideas and viewpoints. The entries below trace some of its pieces on building with and deploying Claude.

**Sep 14, 2026.** "Deploying AI from pilot to production," a guide written with Accenture, sets out seven considerations for moving enterprise AI from pilot to production, along with the decisions leadership needs to make to get there.

**Sep 28, 2026.** "Automating eval design and hillclimbing with Claude" gives principles for designing evals (evaluations) and hillclimbing against them "without fooling yourself," and shows how the `build-eval` and `hillclimb` commands of the claude-api skill apply those principles.

**Oct 8, 2026.** In "How Block orchestrates Claude Fable across thousands of pull requests," Bradley Axen, Head of AI Capabilities at Block, explains how his team evaluates new large language models, how Claude Fable 5 orchestrates company-wide code migrations, and why he regards safeguards as a critical part of deploying frontier intelligence responsibly at scale.

**Oct 22, 2026.** "Building agents: When to fold subagents into your main agent loop" argues that, for agents built in Claude Platform, using fewer subagents in favor of progressively disclosed context and tools can improve quality while lowering cost and latency. The article covers when and how to migrate.